**Add to bundle in the Claude Tag gateway dialog**

**Add to bundle** is the button on the bundle step of Claude Tag's **Connect a gateway** dialog. Clicking it creates a connection in the chosen access bundle, and that connection's allowed website is the gateway's host. The gateway is the service you run between Claude and your internal systems. First pick a bundle from the **Access bundle** list, or make one: click **New bundle** if the dialog shows it, type a **Bundle name**, and click **Create bundle**. To finish registering without any bundle, click **Not now**.